Owen wants a one-call listing of his build agent's past sessions and has begun writing a routine that scans transcript lines to produce an overview of each.

The Claude Agent SDK exports a helper for this: `foldSessionSummary` in TypeScript, `fold_session_summary` in Python. It builds the `SessionSummaryEntry` values that a `SessionStore` (the adapter mirroring transcripts to your backend) returns from `listSessionSummaries`. Owen calls it on each batch inside his `append` method.

Several rules apply. He skips any batch whose key has a `subpath`, because subagent transcripts must not contribute to the main session's summary. The fold never sets `mtime`, the summary's storage write time, so he stamps it at persist time: through the `options.mtime` argument in TypeScript, or by overwriting the field on the returned entry in Python. He also serializes the read-fold-write, since concurrent `append` calls for one session can race.